Measured figures beat estimates when profiling Claude API spend, and fetching them involves no model call, so no tokens are spent in the process. Some care is still required. Date limits constrain the range that a query may ask for, rows are paged, and empty results follow rules of their own, all of which should be learned ahead of any query. The interface that supplies these figures, to organizations holding its credential, is the Usage and Cost Analytics API.